Several developers at a design agency sign in to Claude Code with their personal accounts out of habit, and the operations manager wants everyone on the company's account. He has added a key to a repository's `.claude/settings.json`, yet nothing stops the personal sign-ins.

The key, `forceLoginOrgUUID`, is the right one: it pins claude.ai logins to your organization. The problem is where he put it. Claude Code allows `forceLoginOrgUUID` in any settings file, including user (`~/.claude/settings.json`), project (`.claude/settings.json`), and local (`.claude/settings.local.json`) settings, but only managed settings enforce it. Managed settings are the ones an organization deploys. To make the pin binding, he moves the key out of the project file and into the agency's managed settings.